An online chess academy has caught a club sharing its login during a free trial. The academy's Python backend must note that the club is suspended and drop the label that placed it in the trial group, ideally in one call.

The academy keeps a Claude Platform user profile for each end customer, and the Anthropic Python SDK edits one with `client.user_profiles.update()`. The profile's stored `uprof_` ID is the first argument:

```python
client = anthropic.Anthropic()

profile = client.user_profiles.update(
    profile_id,
    external_user_details={"account_status": "suspended"},
    metadata={"trial_cohort": ""},
)

print(profile)
```

`account_status` records the academy's own decision about the club. The empty string deletes the `trial_cohort` metadata key, and other metadata keys are left as they were. Only the fields sent are changed. The client needs credentials for the organization that created the profile.